Phrases such as "ECOG 0-1", "BRCA mutation" and "HbA1c > 8%" appear in the inclusion and exclusion text that defines who may join a trial. A clinical research coordinator working with Claude can search that text by keyword and also screen studies by demographic and clinical criteria, including age and sex. The tool that matches trials in this way is `search_by_eligibility`, one of the six primary tools of Claude's ClinicalTrials.gov connector.